**Q: I was told `anthropics/claude-code-action@v1` always needs an Anthropic API key. Is there really no other way to authenticate?**

There are several. The Claude Code GitHub Action's `anthropic_api_key` input is required when the run calls the Claude API, with two exceptions. You can authenticate with `claude_code_oauth_token`, which comes from a Claude subscription, or with workload identity federation, which is set up through a Claude Console service account and needs no stored secret.

You can also route the run through a cloud provider instead of the Claude API:

- `use_bedrock` for Amazon Bedrock
- `use_vertex` for Google Cloud's Agent Platform
- `use_foundry` for Microsoft Foundry

With those three inputs the run signs in with your cloud account, and `anthropic_api_key` is not used.